`CMA_RISK_DETECTION__SERVE` wins over the settings file when it appears as a line in `.env` on a Docker Compose deployment of self-hosted Claude Managed Agents. This matters when you turn off risk detection, the agent review feature, by setting `serve: false` under `risk_detection`. Delete the line from `.env` and follow the Docker Compose restart step. Before making these changes, resume any paused agents that you want to run again, because the console can't resume them afterward.